**A plan-first prompt for valuing Netflix with Claude**

A plan-first valuation prompt asks Claude to describe the work and pause for review. For Netflix it reads: "Create a plan for valuing Netflix (NFLX) using DCF methodology. List the data you'll need, calculations you'll perform, and assumptions you'll make. Let me review before you proceed." DCF stands for discounted cash flow. This wording replaces "Do a complete valuation analysis of Netflix," an open-ended request that leaves too many decisions to Claude.